User ID, email address, IP address and user agent are the attester details that the Compliance API exposes for claude.ai Security posture, and they are personal data. An attester is a person who records how the organization stands on a security control. Activity Feed events carry all four values, and the results endpoint's `attested_by` field carries the user ID where it is returned. Copies that you collect outlive the person's membership in the organization, so tell the people who attest before collection starts.